**What do I need before testing or publishing a Linked billing app?**

*I hold the Billing role in our organization. Is that enough to handle testing and publishing for our Claude Platform OAuth app?*

It isn't. Two prerequisites apply to testing and publishing a Linked billing app (currently in beta): you need the Admin role in your organization, and the app must already be set up for Linked billing. The Billing role matters in a different place. A test user can link an organization to the app if they have either the Admin or the Billing role in the organization being linked. Testing and publishing on the app owner's side calls for Admin, so ask someone with that role to do it or get the role yourself.